**Q: Our repo already has a top-level `skills/` directory. Will Managed Agents search the whole tree and find it?**

No. At session start, Claude Managed Agents (beta) scans a single place in a mounted GitHub repository: the `.claude/skills` directory at the root. A path like `skills/code-review/SKILL.md` lies outside `.claude`, so it isn't discovered. Move it to `.claude/skills/code-review/SKILL.md`.

One related case behaves a little differently. A `.claude/skills` directory located deeper in the repository, for instance inside a package subdirectory, isn't announced to the agent when the session begins. Those skills can still surface later, once the agent reads files under that subtree. For a skill the agent should know about from the start, use the root directory.